Diego is building a research helper for a biology lab. One question may need several lookups in a row, yet he doesn't want a single question to keep the program calling the lab's server indefinitely.

A bounded tool loop covers both needs. When the Messages API returns `stop_reason` `tool_use`, Claude wants to call tools. The Python client in the MCP (Model Context Protocol) client tutorial, 2026-07-28 version, runs those tools on the MCP server, sends the results back and asks Claude again, but only for up to `MAX_TOOL_TURNS` rounds. The constant is set to 10, and Diego can adjust it to allow more or fewer rounds per query. If Claude still wants tools at the limit, the client stops and says so.

```python
MAX_TOOL_TURNS = 10

for turn in range(MAX_TOOL_TURNS + 1):
    # ... call the Messages API, handle other stop reasons ...
    if turn == MAX_TOOL_TURNS:
        final_text.append(f"[Stopped after {MAX_TOOL_TURNS} tool-use turns]")
        break
```